`deletion_protection` is the one optional argument of the `anthropic_rbac_group` resource in the Anthropic Terraform provider. It is a Boolean with a default of `true`, and it decides whether Terraform refuses to destroy or replace the RBAC (role-based access control) group. Both of those operations delete the group. Anyone who intends to destroy or replace it has to set `deletion_protection` to `false` and apply that change first.